A venture investor who backs companies outside software development wants to know whether the changes in programming say anything about her own sectors, and what insiders expect next.

Cursor co-founder Michael Truell gave his view in a Q&A with Anthropic. He called coding a bellwether, an early indicator, for what's going to happen in a lot of other spaces. The move from asking questions to really taking on action, he said, is fertile ground for people who want to build companies in other fields. For Cursor, the AI coding platform, he said: "The biggest trend we're excited about is coding agents that can run for hours or days productively and really work with you." He said Cursor is also excited about companies starting to have internal software factories that are always improving their software on autopilot.